**Runbook: new output is ready and the last response was discarded**

Use this procedure in an application built on async tools in the Claude Messages API, where a slow call first gets a `tool_result` with `status: "running"` and further results follow as late results.

**When it applies.** You did not append Claude's most recent response to `messages`, perhaps because it came back empty or because `max_tokens` truncated it inside a tool call. The conversation still ends with your previous `user` message. Put new results there.

**Step 1. Search that message for the call's `tool_use_id`.**

**Step 2. No match.** Add the new block. This holds for a running result and for a final one.

**Step 3. The match is a progress update** (a late result that is still running). Build one replacement block containing the earlier output plus the new output, and give it the new result's `status`. Skipping the earlier output removes it from the conversation.

**Step 4. The match is the first running result and the work has finished.** Substitute the final result alone, with the job ID in it.

**Step 5. The match is the first running result and the work continues.** Change nothing. A first running result isn't a place for output, so hold the new output, go on waiting, and include it in the call's final result.

**Step 6. Claude needs the held output earlier.** Send the request again. Once Claude has responded, deliver the output as a late result after that response.

**Before sending.** Leave the other blocks as they are, including an answer to a `wait` call, which records how that wait ended. Expect that a late result placed after a discarded response can invalidate the prompt cache from the previous result on. If you send `thread`, review its rules before editing an earlier message.